**Q: My team uses a room booking MCP server with Claude in chat, and people are tired of approving every little search. Do they really have to click confirm each time? We still want a check before anything gets booked, though.**

They don't have to approve every search. In chat, when Claude is in Manual mode, it asks the person to confirm before it uses a tool, and that is the prompt your team is seeing. The person can choose to always allow a tool that only reads data, such as `find_available_rooms`, which looks up free rooms. Searches then go through without a confirmation, while a tool such as `book_room` still asks for confirmation each time, so every booking gets checked. This works when searching and booking are separate tools on the server.